Before approving a new tool for his team, an accounting operations lead at a logistics firm wants a parts list: what exactly comes inside it, and which piece drives the whole process?

For the Month End Closer plugin in the Claude marketplace, there are five skills and one component that runs the close. The skills are `accrual-schedule`, which builds the accrual schedule; `audit-xls`, which checks spreadsheets for errors; `roll-forward`, which builds a roll-forward schedule for a balance-sheet account; `variance-commentary`, which explains movements in the numbers; and `xlsx-author`, which writes a .xlsx file to disk. The sixth item, `month-end-closer`, runs the month-end close for an entity and stages the resulting package for controller sign-off.